Quality control at a circuit-board shop runs through an assistant that orders automated inspections. Whenever a board is rejected, the tool reports failure and includes the microscope photo of the bad solder joint. Only those requests bounce, with a 400 from the Messages API: ``all content must be type `text` if `is_error` is true``.

A failed `tool_result` accepts text blocks and nothing else. The rule holds whether the failure is marked with `is_error: true` or with `status: "failed"`, the field that async tools use, so switching from one to the other changes nothing. The developer removes the image from `content` and describes the problem in words, such as "Inspection failed: solder bridge near the power connector". Deleting the photo without adding text would lead to a different error, because the `content` of a failed result can't be empty either.